Redrafting a policy for one gap can expose another provision that is also clearly out of line with the regulation. That extra problem is meant to be reported, not quietly corrected. Claude is instructed to describe it in the reviewer note at the top of the memo, state that it was not included in the redraft, and suggest a follow-on gap. The instruction comes from the policy-redraft skill in the regulatory-legal plugin of Anthropic's claude-for-legal repository.